**Aren't the files in `.claude/agents` only for subagents? I want my main Claude Code conversation to use a custom system prompt.**

They aren't limited to subagents. An agent defined in `.claude/agents` can also be the default agent for your main conversation, and that is a way to run Claude Code with a custom system prompt. There are two routes. One is to add `"agent"` to `settings.json`. The other is to pass the agent's name when you launch the CLI, in either spelling:

```
claude --agent <name>
claude --agent=<name>
```

Define the agent file first, then start Claude Code with its name. Custom agents used this way are a powerful building block that often gets overlooked.